`morning-plant-pulse`, a scheduled skill in Claude for Manufacturing, needs either a scheduled export or a live connector. A file that someone drags into the conversation is neither, although it is accepted as valid data for a first run once the user confirms what it is. To move from hand-dropped files to scheduled ones, the plant uses the export request specification, which spells out the export to set up. The `onboarding` skill has Claude explain this plainly and record the dragged-in file's cadence as "manual, not scheduled".